Blocking a write tool does not stop a skill in Anthropic's sales plugin (anthropics/knowledge-work-plugins). The skill carries on and gives the person a checklist of changes to make manually. Block is one of three settings, alongside allow and ask, that apply tool by tool within every connector, and according to the README the skills stay inside those limits. Admins manage all of this through connector permissions.